A food-packaging manufacturer ships a small manifest beside every data extract, listing the row count that the source system expected. A developer adding Claude activity to the same pipeline searches the responses for that expected number and finds nothing to copy.

List endpoints of the Claude Compliance API return no `total_count` field and no checksum, so the server supplies no figure to match. The evidence that a run completed comes from what the client logs. The manifest for this source should hold:

- The starting cursor.
- The terminal `last_id`.
- The number of records exported.
- The run timestamp.
- The `request-id` of the final page.

For the Activity Feed at `/v1/compliance/activities`, the final page is the one where `has_more` is `false`. How much activity a run returned is not a completeness check, so a plausible-looking count does not replace the other entries.